`input_examples` is an optional field on a tool definition in the Claude API. It holds an array of objects, and each object is a concrete sample of valid input for that tool. Claude uses these samples as a demonstration of how to use the tool more effectively. The field is especially helpful for complex tools: those whose inputs contain nested objects, those with optional parameters, and those whose inputs are sensitive to format.